Half an hour after a pod got stuck, a developer at a pet-sitting marketplace looks at its recent log output and sees nothing that explains the wait. Out of habit she limited the output with `--since`, which hid the useful part.

Her stack runs a Claude Enterprise MCP tunnel, and she suspects that the tunnel has reached its limit of tunnel clients. The proof is the line `relay reports this tunnel at capacity` in the tunnel client's log. The client writes it only in about the first minute of its wait, so she should read the log without `--since`.

Finding the line doesn't always mean trouble. On Helm, an older line from a pod that shows `2/2` under `READY` needs no action. Otherwise, she stops an unneeded client. These instructions cover a research preview tunnel only on release 3.0.0 or later.